# How to Move Off the Deprecated Smart Summary Interfaces in the Zoom Windows Meeting SDK

Two smart summary interfaces in the Zoom Windows Meeting SDK are deprecated, according to the singleton hierarchy guide shipped with the partner-built Zoom plugin in Anthropic's knowledge-work-plugins repository. The steps below use the guide's general method for the SDK, which it calls a navigation map: start at a service, drill down to the feature, then call methods, expecting more specialized operations at deeper levels.

**Step 1: Find the old names.** Search the project for `IMeetingSmartSummaryController` and `IMeetingSmartSummaryHelper`. The guide lists both as deprecated.

**Step 2: Replace the controller.** A controller groups the features of one domain. Where the code used `IMeetingSmartSummaryController`, switch to `IMeetingAICompanionController`, which is reached from `IMeetingService` with `GetMeetingAICompanionController()`.

**Step 3: Replace the helper.** A helper sits one level below a controller. The successor to `IMeetingSmartSummaryHelper` is `IMeetingAICompanionSmartSummaryHelper`, and the call that provides it is `GetMeetingAICompanionSmartSummaryHelper()`.

**Step 4: Fetch at the right time.** The guide warns that controllers return `nullptr` when the app is not in a meeting, so wait for the `MEETING_STATUS_INMEETING` callback and check the pointer before using it.

```cpp
meetingService->Join(joinParam);
// ... wait for MEETING_STATUS_INMEETING callback ...
IMeetingAICompanionController* aiCtrl = meetingService->GetMeetingAICompanionController();
if (aiCtrl) {
    IMeetingAICompanionSmartSummaryHelper* summaryHelper =
        aiCtrl->GetMeetingAICompanionSmartSummaryHelper();
}
```

The finished path runs from a service (`IMeetingService`), through a controller, to a helper dedicated to AI Smart Summary. After joining or leaving a meeting, the guide says to get controllers again, because earlier pointers may be invalid.